Partway through a car-rental chat, the branch runs out of vans, and the assistant must stop offering them. The developer's workaround is to rebuild the system prompt and resend the history.

On Claude Fable 5.2 that is risky. Changing `system` in an existing conversation can fail the prefix check, and a request that fails it gets a 400 error. There are two ways to deliver new instructions once a conversation is underway, and both add to the end instead of editing the start. The first is to put the instruction, such as "Vans are no longer available at this branch," in the newest turn. The second is to append a system message to the conversation. That second route depends on mid-conversation system messages, so it works only where that feature is available. Anywhere else, the rental app should use the newest turn.